**Q: We run several workspaces on Claude Platform. Does it matter which one is selected when I add an MCP tunnel?**

Yes. Each MCP tunnel belongs to one workspace, so choose it first. In the Claude Console, open the MCP tunnels page (`platform.claude.com/workspaces/default/resources/mcp-tunnels`), use the workspace picker in the sidebar to select the workspace that should own the tunnel, click **New tunnel**, and give the tunnel a name.

Two conditions apply before any of this works for you. Your Console role must be one that can manage MCP tunnels, and the feature is in research preview on Claude Platform, with access requested at https://claude.com/form/mcp-tunnels.